Response `usage` data is the only ground truth for whether Claude prompt caching works. Its fields, including `cache_read_input_tokens` for tokens served from cache and `cache_creation_input_tokens` for tokens written to it, show what the cache actually did on a Claude API request. Nothing else will, because the costliest caching failure in production is silent. Requests go on succeeding, no error is returned, and the one consequence is a larger bill.